Dynamic, user-responsive applications need to change course when a person gives feedback or states a preference, for instance when a user is shown a sample image and asked whether it works before a video is produced. A fixed sequence of steps struggles to do this. On the Claude API, the pattern that handles it is the agent, in which Claude is given an objective and tools and adjusts how it uses them.